A newly hired quality coordinator needs a corrective action report drafted today. The plant has an official form for it, but no copy is on hand, and he worries that the work must wait.

It can go ahead. The `root-cause-capa` skill in Anthropic's Claude for Manufacturing plugin drafts an 8D, a report organised around eight disciplines numbered D1 to D8. Normally the draft goes into the plant's or the customer's controlled template, captured when the `onboarding` skill was run.

When the plant's 8D template is not available, the skill uses the standard eight-discipline structure and flags that the controlled template was not available. The flag tells the coordinator that the draft is not in the plant's official form. The skill populates D1 to D5 and D7 and leaves D6 and D8 as placeholders, and the quality owner files the document.